Every client tool call on the Claude API reaches the application as a `tool_use` block in the response, carrying the tool name and a JSON object of arguments. The application extracts those arguments, runs the operation in its own code and sends the output back in a `tool_result` block on the next request. The procedure does not change between user-defined tools and Anthropic-schema tools (`memory`, `bash`, `text_editor`, `computer`, `browser`), whose schemas Anthropic publishes.